# Adding an MCP toolset to a Claude API request that already caches its tools

Suppose an inventory assistant on the Claude API has one hand-written tool and uses prompt caching. A `cache_control` marker sets a breakpoint, and the prefix up to that point is cached. These steps cover extending the request with an `mcp_toolset` entry, which expands into several tools.

**Step 1: Review the existing marker.** For ordinary tools, the marker belongs on the final entry of the `tools` array, at the same level as `name`, `description` and `input_schema`:

```json
{
  "tools": [
    {
      "name": "check_stock",
      "description": "Look up the units in stock for a product",
      "input_schema": {
        "type": "object",
        "properties": {
          "sku": { "type": "string" }
        },
        "required": ["sku"]
      },
      "cache_control": { "type": "ephemeral" }
    }
  ]
}
```

Everything from the first tool through the marked one is cached as the tool-definitions prefix.

**Step 2: Mark the toolset entry.** To include the MCP tools in the cached prefix, set `cache_control` on the `mcp_toolset` entry itself. The order of tools inside an MCP toolset is outside your control, so you don't pick a last tool by hand. The API takes the marker from the entry and applies it to the final tool after expansion.

**Step 3: Expect a full invalidation when the definitions change.** The cache is layered as `tools` → `system` → `messages`, and a change at any level invalidates that level along with all later ones. Tool definitions come first, so modifying them discards the tools, system and messages caches together.

**Step 4: Know which switches spare the tools level.** Turning web search or citations on or off invalidates the system and messages caches, which begin one level further down the hierarchy.